**Anthropic Go SDK 2.15.0: data controls and compliance review**

Version 2.15.0 of the Anthropic Go SDK (anthropic-sdk-go) came out on 2026-11-24 with three API features. Google-managed data controls were added in two places, for Google Cloud projects and for user profiles. The third feature was support for compliance review cases, notices and items.